Workspaces arrived in Anthropic's Developer Console on September 10, 2024. The release gave organizations that use the Claude API four capabilities. With Workspaces, an organization could set custom spend limits or rate limits, gather its API keys into groups, follow usage project by project, and control access through user roles. Anthropic described the feature further in a blog post about Workspaces.